Omar, a restaurant group's purchasing assistant, mentions Claude in a Slack channel he uses every day. This morning the reply is: "Couldn't check this channel just now. Please try again in a moment." He starts writing to IT, assuming something has broken.

A retry should come first. Claude Tag, the Claude app for Slack, checks each channel for guests before replying when an organization restricts Claude in channels that include Slack guest accounts, which is the default. Omar's message means that check briefly failed, so Claude declined this one reply rather than guess whether guests were present.

He should mention `@Claude` again, because the check usually passes on retry. If the same channel produces this message repeatedly, he should report it to his Claude admin, the person who manages the organization's Claude account at claude.ai.